# Worked example: blocking "drop table" with a Claude Code PreToolUse hook

This bash script is a Claude Code hook, a shell command that Claude Code runs at a lifecycle event. It is meant for `PreToolUse`, the event that fires before a tool call executes.

```bash
#!/bin/bash
INPUT=$(cat)

COMMAND=$(echo "$INPUT" | jq -er '.tool_input.command // ""') || { echo "Blocked: can't read hook input" >&2; exit 2; }

if echo "$COMMAND" | grep -qi "drop table"; then
  echo "Blocked: dropping tables is not allowed" >&2
  exit 2
fi

exit 0
```

**Reading the input.** `INPUT=$(cat)` captures the JSON on stdin, which includes `hook_event_name`, `tool_name` and `tool_input`. With the Bash tool, `tool_input.command` is the shell command that Claude wants to run, and `jq` extracts it.

**Case 1: the command contains "drop table".** The script prints its reason to stderr and exits 2. Exit code 2 blocks the action, and the stderr line becomes feedback that Claude can adjust to.

**Case 2: the command is `npm test`.** Nothing matches, so the script reaches `exit 0`, makes no decision, and leaves the call to the normal permission flow.

**Case 3: the input has no command.** The `// ""` fallback turns the missing value into an empty string, so again no decision is made.

**Case 4: `jq` can't read the input.** The `||` branch exits 2 and blocks. Using 2 here matters: on most events, an exit code other than 0 or 2 with no valid JSON output lets the action proceed. The exception is a hook whose failure blocks the action, such as one with `onFailure` set to `"block"`.